**I'm on an Apple Silicon Mac. Am I right that the local test script for Claude Code Base Action sorts out the container architecture for me?**

Yes. When it runs on an Apple Silicon Mac, the `./test-local.sh` script in Claude Code Base Action automatically adds the `--container-architecture linux/amd64` flag. The project's contributing guide says the flag is there to avoid compatibility issues. This is the script that runs the project's integration tests, executing the GitHub Action workflow locally using Docker, so you start it on Apple Silicon the same way as elsewhere and don't have to pass the flag yourself:

```bash
./test-local.sh
```